**Q: My plan for Claude Models on Google Cloud (Anthropic managed) is to set the workspace default to US once and skip per-call changes. Will that work?**

Not on that platform. Its workspace inference geo settings aren't configurable: every workspace allows all inference geos and uses `"global"` as the default, and the Claude Console shows both settings as read-only. Workspace geo, which governs storage at rest, isn't configurable there either.

A request without `inference_geo` may therefore run in any available geography. For US-only inference, set the parameter on each Messages API request, using a Claude 4.6 or later model. In the Python SDK, the call looks like this:

```python
response = client.messages.create(
    model="claude-opus-5-6",
    max_tokens=1024,
    inference_geo="us",
    messages=[{"role": "user", "content": "Explain binary search briefly."}],
)
```